Allo, a sales communication plugin on the Claude marketplace, has a group of tools whose names refer to calls and dialing. Two of them mention the dialing queue, one mentions call tags and one mentions the call flow:

```
allo_add_to_dialing_queue
allo_get_dialing_queue
allo_add_call_tags
allo_get_call_flow
```

All four appear in the tool list on Allo's page, claude.com/marketplace/plugins/allo.